`initiate`, a command in the equity-research plugin of Anthropic's anthropics/financial-services repository, hands its work to a skill. The body of the command file gives Claude this instruction:

```markdown
Load the `initiating-coverage` skill and begin the 5-task workflow to create an institutional-quality initiation report.
```

Two steps follow from that line: Claude first loads `initiating-coverage`, then starts the workflow of five tasks. The intended product is an initiation report of institutional quality, which the repository treats as a draft for a qualified professional to review.